A field ecologist has started a small company and has no engineering team. She can describe every step her samples go through, but she doubts that one scientist working with an AI model could build all the software a company like hers needs. She wants to hear from someone in a similar position who has done it.

A session from Code with Claude addresses her doubt directly. Its title is "Claude can code, experts still matter: building BioKEA's biodiversity stack". It presents how a scientist-founder built BioKEA's full biodiversity discovery stack, meaning the whole set of software behind the company's discovery work, with Claude as primary coding partner. The case fits her question because the builder was a scientist and the scope was the full stack. The session's page is at https://claude.com/code-with-claude/session/sf-ext-claude-can-code-experts-still-matter-building-biokeas-biodiversity-stack.